**Finding encryption key activity in Google Cloud audit logs**

An administrator looking for a record of who read or changed an organization's encryption key registrations on Claude Models on Google Cloud (Anthropic managed) should not search the Data Access logs that hold most API routes. Calls such as `GET /v1/organizations/external_keys` and `DELETE /v1/organizations/external_keys/{external_key_id}` go to the service's other log type. For all external key routes, reads as well as writes, that log type is Admin Activity.